Collaborative editing, track changes and AI writing assistance belong to the premium features of CKEditor 5, a rich-text editor that comes in free and premium editions. A developer who wants these features in a JavaScript project can find support for them in the CKEditor plugin for Claude, available through the Claude plugin marketplace on claude.com.